**`_format_prompt` and prompt templates**

`_format_prompt` is the Python method that fills prompt templates in the Claude Cookbook orchestrator-workers recipe, published December 19, 2024. Prompts there are templates that accept runtime variables such as `task` and `context`, and the method inserts them with `template.format(**kwargs)`. When a template needs a variable that was not supplied, the resulting `KeyError` is caught and raised again as a `ValueError`.

```python
def _format_prompt(self, template: str, **kwargs) -> str:
    try:
        return template.format(**kwargs)
    except KeyError as e:
        raise ValueError(f"Missing required prompt variable: {e}") from e
```